Availability of the browser and computer use SDK toolsets has two limits: the feature is in beta, and only select Claude models support it. These Python and TypeScript SDK classes let Claude act in a web browser or on a desktop. They are offered on the Claude API, Amazon Bedrock, Claude Platform on AWS, Claude Models on Google Cloud (Anthropic managed and Google managed), and Microsoft Foundry (hosted on Anthropic or hosted on Azure). Which models qualify varies with the platform.